# Google-managed data controls in the Claude API

A user profile in the Claude API, identified by an ID of the form `uprof_...`, carries settings for encryption keys and storage buckets used with Claude on Google Cloud's Agent Platform. These settings live in a `BetaGoogleManagedDataControls` object, whose `type` is always `google_managed_data_controls`. Each profile has exactly one. You can read it and update it, but you cannot create or delete it.

To read it, call the beta endpoint Get Google-Managed Data Controls, `GET /v1/user_profiles/{user_profile_id}/providers/google/data_controls`. The response gives the profile's keys and buckets, together with each region's status.

## Two controls

The `cmek` field is the customer-managed encryption key control. It describes the key in the end customer's Google Cloud KMS that is set for each region. With `type: "disabled"` it is off and has no keys. With `type: "enabled"` it is on and has a key for at least one region.

The `storage` field is the customer-owned storage control, which describes the end customer's Cloud Storage bucket for each region. It follows the same pattern: `disabled` has no buckets, and `enabled` has a bucket for at least one region.

## Regions

Keys and buckets are set per region. The Google endpoint that receives a request determines its region:

| Region code | Google endpoints |
|---|---|
| `us` | The US multi-region endpoint, and the regional endpoint of every location whose name starts with `us-` |
| `eu` | The EU multi-region endpoint, and the regional endpoint of every location whose name starts with `europe-` |
| `sg` | The `asia-southeast1` regional endpoint |
| `global` | The global endpoint, wherever Google serves the request |

Anthropic may add regions.